**We already have a Google Web application OAuth client, and its secret starts with `GOCSPX-` like the admin console expects. Fine to reuse it for our Claude Desktop MCP server?**

Don't reuse it. The prefix is the same for both Google client types, but the secrets are treated differently. A **Web application** client's secret is confidential. Google doesn't treat a **Desktop app** client's secret as confidential, and that is the reason the Enterprise Admin Console accepts it in the **Client secret** field. For a Claude Desktop managed MCP server that signs users in with Google, always create a client of the **Desktop app** type and use that client's ID and secret.